**Q: Someone on my team says `claude-ai` is a reserved name in Claude Code and that I need to rename my skill. Do I?**

No, that information is out of date. Claude Code 2.1.282 did reserve the `claude-ai` name, but version 2.1.283 (September 25, 2026) reverted the reservation.

After the revert, skills, commands and workflows named `claude-ai` load again, and so do MCP servers' skills and prompts with that name. Permission rules were affected too: `Skill(claude-ai:*)` rules are ordinary prefix rules, with no special handling of the name.

If something named `claude-ai` won't load on your machine, run `claude --version`. An installation on 2.1.282 has the reservation, and updating to 2.1.283 or later removes it.